Moving an old codebase to a new framework is Ingrid's project. Her agent first inventories the files, then plans the changes, then edits, then tests. After each stage she has been copying notes into a fresh conversation herself, because the file dumps from earlier stages crowd out the later work.

SDK-based automatic context compaction can take over that condensing. According to the Claude Cookbook tutorial of November 24, 2025, it is ideal for multi-phase workflows in which each phase can summarize its progress before moving on.

With `compaction_control` set on the Python tool runner (Anthropic SDK 0.74.1 or later), exceeding the token threshold makes the SDK inject a summary prompt, clear the history and continue from the summary. Summaries drop detail, so each phase should build on summaries, not raw output. For Opus 4.6, the recommendation is server-side compaction.